**I searched for something like "meeting_app" among Zoom's scopes and found nothing. What do the calls for adding and removing an app in a meeting actually use?**

The resource is called `open_app`. Under "In-Meeting Apps", the granular OAuth scopes reference in the Zoom plugin for Claude (partner-built, in Anthropic's knowledge-work-plugins repository) lists `meeting:write:open_app` for adding a meeting app and `meeting:delete:open_app` for deleting one. Both also come with an `:admin` suffix, giving `meeting:write:open_app:admin` and `meeting:delete:open_app:admin`. Neither endpoint is listed with a `:master` variant, and these two endpoints make up the whole of that table.